**Q: `ant` is ignoring my active profile and using Google credentials. I only have one `ANTHROPIC_GOOGLE_CLOUD_*` variable set, so surely that's not enough?**

One is enough. The `ant` CLI has three settings for Claude Models on Google Cloud (Anthropic managed): the project, the workspace ID and the location. They come from the `--google-cloud-*` flags or the `ANTHROPIC_GOOGLE_CLOUD_*` variables, and the CLI uses them when any single one is set. It then obtains its credential from Google Application Default Credentials.

In the CLI's credential order, these settings rank after the Workload Identity Federation environment variables and ahead of the active profile, which explains what you see. Unset the leftover variable, rather than blanking it, if you want the active profile to apply.